**Q: Which keys let me reach a single teammate in a Claude Code agent team? And what does Escape do?**

In the experimental agent teams feature, the lead's terminal lists teammates in the agent panel, which sits below the prompt input. Press the up and down arrows to select a teammate. Press Enter to open that teammate's transcript and message it directly. Escape depends on where you are. From the panel, it clears your selection. While you're viewing a teammate's transcript, it interrupts that teammate's current turn, so pressing it there stops the work in progress for that turn.